**Claude Opus 4.7 keeps all earlier thinking, so every block I send back is guaranteed to stay in context, yes?**

Not guaranteed. Keeping thinking from all earlier turns is the default for Claude Opus 4.7, but a block can also be dropped in two other situations on the Claude API: after a model switch, or after an edit to the conversation history. The rules for those cases are covered under preserved thinking.

This matters if your app lets users rewrite an earlier message or moves a conversation from one Claude model to another. A dropped block affects the prompt cache: cached messages miss from that block on, while the drop itself leaves the cached tools and system prompt in place.